A new IT administrator inherits a wiki page that tells engineers where the company's Claude Code plugin catalog lives. She wants to know how that location gets recorded and where she can approve or forbid catalogs.

The object she needs is a marketplace source, which says where Claude Code fetches a `marketplace.json`, the file that defines a plugin marketplace. It appears in these places:

* `claude plugin marketplace add` builds one from the string you pass.
* In the `extraKnownMarketplaces` setting, you write it yourself as the `source` object.
* Administrators write them in two policy lists: `strictKnownMarketplaces`, the allowlist, and `blockedMarketplaces`, the blocklist.

An engineer might run:

```bash
claude plugin marketplace add acme/plugins
```

A marketplace source is separate from a plugin source, which sits in an entry inside `marketplace.json` and says where one plugin is fetched from.